When two individually reasonable runtime options combine into an inconsistent configuration, three repairs are available, and they are not equally preferred. Refusing the combination at load time with a clear error comes first. Reordering normalization, the loading step where one option's value can rewrite another's, so a security option is never silently overwritten, comes next. Last is an explicit dependency in which turning on one option requires the other and a notice is logged. This order comes from the Configuration Interaction Audit, stage 3 of the attack-surface-analysis skill in Claude Code's Claude Security plugin.